**Q: My service is all asyncio. I figured the Google Cloud client for Claude is sync-only and I'd need to wrap it in threads. Right?**

No wrapping is needed. The Anthropic Python SDK includes `AsyncAnthropicGoogleCloud`, the async version of `AnthropicGoogleCloud` for Claude Models on Google Cloud (Anthropic managed). Construct it with the same `project`, `location` and `workspace_id` arguments. Use `await` for a single reply, and `async with` plus `async for` to stream text:

```python
from anthropic import AsyncAnthropicGoogleCloud

client = AsyncAnthropicGoogleCloud(
    project="your-gcp-project", location="us-central1", workspace_id="wrkspc_..."
)

message = await client.messages.create(
    model="claude-haiku-5-5",
    max_tokens=1024,
    messages=[{"role": "user", "content": "Hello!"}],
)

async with client.messages.stream(
    model="claude-haiku-5-5",
    max_tokens=1024,
    messages=[{"role": "user", "content": "Hello!"}],
) as stream:
    async for text in stream.text_stream:
        print(text, end="", flush=True)
```